**Q: My subagent system prompt has grown so long that passing it to Claude Code on the command line no longer works. Is there a way around that?**

Put the prompt in a file and use `--append-subagent-system-prompt-file`. Claude Code 2.1.261 (September 4, 2026) added this flag to read the subagent system prompt from a file, and it was introduced for prompts too large to pass on the command line.

```bash
claude --append-subagent-system-prompt-file ./subagent-prompt.txt
```

In this example, `./subagent-prompt.txt` is a placeholder for your own file's path. The flag concerns the subagent system prompt, as its name says. It needs version 2.1.261 or later, which `claude --version` will confirm.